**Making a written content policy enforceable by a program**

Ad creatives, marketplace listings, and community content can be checked against a written policy by a program once that policy has become rules. One approach in the anthropics/claude-cookbooks repository leaves the verdict to a deterministic rule engine that keeps a full audit trail. Claude's part is to compile the policy's prose into validated JSON rules and to pull typed fields out of every piece of content, whether text or image. The Capabilities guide that shows this is "Content Policy Enforcement with Claude".